Natasha Mohanty is SVP of Engineering at Doppel, a platform that stops phishing and other social engineering attacks. In Anthropic's case study, which says Doppel's engineers spend less time firefighting and more time on new products, she described their work this way: "Instead of patching one miss at a time, they're building the systems that patch themselves." A miss here is a detection failure.